**With most cloud services I provision first and set spending limits afterwards in a second step. Does that habit carry over to Claude Managed Agents sessions?**

It doesn't. Once a Managed Agents session has been created with no budget, there is no way to give it one. If you want a spending cap, decide on it up front and put it in the parameters of the call that creates the session. The amount is written in cents. Here is a $10.00 cap in the Anthropic Rust SDK, where the session methods sit under the beta namespace `client.beta()`:

```rust
let cap = BetaMonetaryAmount::builder().amount("1000").currency(BetaCurrency::Usd).build();
let params = SessionCreateParams::builder()
    .agent(&agent_id)
    .environment_id(&environment_id)
    .build()
    .budget(BetaManagedAgentsBudget::limit(cap));
let session = client.beta().sessions().create(params).await?;
```

`agent_id` and `environment_id` identify an agent and an environment that you made earlier.